**Three Anthropic keys, no labels. Can the prefixes tell me which ones talk to the Compliance API?**

They can. Match the start of each key:

| Prefix | Key type | Compliance API support |
| --- | --- | --- |
| `sk-ant-api01-...` | Compliance Access Key | All endpoints except parts of the Safety Cases API |
| `sk-ant-admin01-...` | Console Admin API key | Activity Feed and Safety Cases |
| `sk-ant-api03-...` | Claude API key | None |

The `admin01` key also serves the Admin API, and it works for Safety Cases when it was created while the Safety Cases API was available. The `api03` key exists for calling Claude models through the Claude API. Read carefully, because `api01` and `api03` differ by a single digit and do entirely different jobs.